# Which credential can read a flagged message?

`GET /v1/compliance/review/items/{item_id}` is the Compliance API endpoint (beta, Claude API) for reading a message that Anthropic flagged for your organization. The permission it asks for depends on the kind of credential and organization you have.

**You work in a Claude Console organization.** Use an OAuth token with the `flagged_messages:read` scope, and confirm that the token belongs to a user or service account holding the Admin role. Both conditions apply.

**You hold a Compliance Access Key.** Give the key the `read:compliance_review_items` scope.

**Your Compliance Access Key belongs to a parent organization, or to an organization under a parent.** Two other scopes are accepted in place of `read:compliance_review_items`: `read:compliance_user_data` or `read:org_audit`.

**Your key covers every organization under a parent, and that parent has the Compliance API turned off.** The endpoint answers with a 400 whose `error.details.error_code` is `api_key_not_restricted_to_organization`. Go to the organization where the current key was created, which has the Compliance API on, and create a new key there. If "Only this organization" is offered, select it.

Choosing a credential also decides which messages you can reach. A 404 can mean that the message doesn't exist or isn't flagged, but it can equally mean that your credential can't read it. A message that really is flagged may still produce a 404 when it lies outside the credential's organization, or when it belongs to your end customer's user profile or Workspace.